Agent Proxy is Claude Tag's network layer, and Claude's network requests, such as a `curl` command run in a channel, pass through it. It applies a Bundle's domain entries, which are rules about named hosts: an allow entry that matches a request lets it through, and a matching block entry refuses it. These entries are managed with the Claude Tag API, a beta for Claude Enterprise organizations only.